**Recommending a Claude Code plugin from Node.js code**

To have Claude Code suggest an official-marketplace plugin when Claude runs a Node.js tool, print one line to stderr and skip it when the `CLAUDECODE` environment variable is absent, so that direct runs stay clean:

```javascript
if (process.env.CLAUDECODE) {
  process.stderr.write(
    '<claude-code-hint v="1" type="plugin" value="example-cli@claude-plugins-official" />\n',
  )
}
```

Here `example-cli` is a placeholder for the name the plugin has in the official marketplace. The string passed to `process.stderr.write` is the `<claude-code-hint />` tag.